Signing in with Claude, a beta feature, requires an app created in an organization on the first-party Claude API. Claude Platform on AWS, where Anthropic runs the models and AWS handles billing and access, does not currently provide it. Two other betas share that status on Claude Platform on AWS: linked billing and workload authorization grants. All three are exceptions to the general pattern in which beta features reach this platform through the `anthropic-beta` header.